Replay mode, the last part of the runner built by the commerce-builder plugin's `/author-commerce-evals` command, re-scores stored outcomes with no API access, and it is the mode CI runs. Its baseline of known failures is keyed by case and scorer, with scorer keys such as `never_calls:checkout` or `rubric`. A baselined case that starts failing a different scorer is therefore a new failure. A per-dataset pass floor catches a truncated recording, and a dataset with no recordings yet is marked pending and skipped, not passed.